# Checklist: before copying a Claude per-task cost into a forecast

Anthropic's published agent costs were not all priced the same way. Work through these four checks before a figure goes into a spreadsheet.

1. **Find the pricing basis.** In the internal repository-task benchmark that varied the output cap (the per-turn limit on tokens written), Claude Opus 5.5's costs are list prices applied to recorded token counts. Claude Fable 5.1's costs are what a customer is billed with a 5-minute prompt cache. Label each figure with its basis.

2. **Record the cap and the unit.** Opus 5.5 cost $3 USD per attempt with a 16,384-token cap and $4 USD with a 64,000-token cap. Fable 5.1 cost $8 USD and $13 USD at those caps. These are costs per attempt, so they count failed attempts along with solved ones.

3. **Compare your traffic pattern.** Costs for the Chartography chart-reading benchmark on Claude Managed Agents assume steady use. When another session of the same agent has run within the previous 5 minutes, a new session's first request reads the shared system prompt and tools from the cache. A team that sends one chart an hour would miss that window. On Chartography, a standalone chart added about $0.03 USD with Claude Opus 5 or Claude Opus 5.5, and about $0.12 USD with Claude Fable 5.1.

4. **Note what was excluded.** The Chartography costs do not count Managed Agents sandbox time. It added under 1% to the August 2026 runs, a figure that was measured on that chart-reading workload.